**Someone told me that putting a clock in front of a Claude agent speeds it up. That sounds like folklore. Is it real?**

It's a measured technique. Tell the model that time matters and show it how much time has elapsed. In Anthropic's tests, agent runs took 7% to 47% less time this way.

The speed has a price: scores dropped by a few points. That makes the elapsed-time clock a tradeoff lever on the Claude Platform, alongside effort and model choice, and not a free win like prompt caching. The range is wide, and the results are internal and directional, not guarantees. Run your own tasks with and without the clock, and compare both duration and quality before adopting it.